The MCP Financial Services Interest Group (FSIG), a Model Context Protocol community group concerned with adoption and interoperability problems at regulated financial institutions, holds open calls. Nobody needs approval to attend an FSIG call, and nobody needs approval to contribute to the group either. The MCP Code of Conduct and the MCP Antitrust Policy apply to those meetings.